**A caching gain that needs no edits**

Among the changes in moving to Claude Opus 5.6, one asks for no work: prompts that were once too short for caching can now be cached with existing code. For a Claude Sonnet 5 application, this opens the range from 512 tokens up to the old 1,024-token floor. Applications on Claude Opus 4.8, 4.7, 4.6, 4.5 or 4.1 see their floor fall to 512 tokens as well. The value that changed is called the minimum cacheable prompt.